When a customer drifts to questions unrelated to insurance or cars, the Claude chatbot in Anthropic's car insurance example is meant to clarify that it does not discuss unrelated topics and steer the person back. A team can put a number on this by counting responses that relate directly to car insurance or to the particular query that the customer made. The suggested share is 95 percent, and the metric is known as topic adherence.